A technical writer spends whole afternoons in Claude Code revising documentation. The terminal display flickers while output is drawn, and she finds it tiring to watch.

An environment variable introduced in Claude Code 2.1.89 addresses this. Setting `CLAUDE_CODE_NO_FLICKER=1` turns on flicker-free rendering on the alt-screen, the terminal's alternate screen, with virtualized scrollback. In that release the mode is opt-in, so she has to ask for it. She launches Claude Code from her project directory with the variable set:

```bash
CLAUDE_CODE_NO_FLICKER=1 claude
```

Version 2.1.97 later added a focus view to this `NO_FLICKER` mode, toggled with `Ctrl+O`. It shows the prompt, a one-line tool summary with edit diffstats, and the final response.